**Decision guide: which credential for which Linked billing task**

A back end that uses Linked billing, in the Claude Platform OAuth beta, handles more than one credential, and they aren't interchangeable.

**Are you checking a customer's status or calling the unlink endpoint?** For `GET /v1/user_profiles/{id}` and `POST /v1/user_profiles/{id}/unlink`, act as your app's operator service account, with an access token from Workload Identity Federation. Two error codes point to a credential problem, and they mean the same on both calls:

- A `401` says that the credential is absent or invalid, or that it comes from a federation rule lacking `workspace:developer`.
- A `403` says that the caller isn't the operator service account of the app whose client ID is in `oauth_app_id`. It also appears when the account is right but the token is limited to one session.

**Are you reading usage or cost?** The Usage and Cost Analytics API reports usage per user profile, covering requests paid for by you and by your customer alike. It takes an Admin API credential, for example an Admin API key or an OAuth access token that has the `org:admin` scope.

**Can one account do both?** Don't set it up that way. The operator service account's federation rule grants `workspace:developer` by default. That suits the status check and the unlink endpoint, but it isn't `org:admin`. Adding `org:admin` would give the account a scope that reaches across the whole Admin API, far more than usage reporting. Keep a separate Admin API credential for analytics calls.